Roughly 30 days is how long it took, with Claude Code, to ship a full Signal Messenger integration for one of the first crisis hotlines reachable directly on Signal. Both the timeline and the "one of the first" claim come from William Bondurant, speaking to Anthropic as CTO of that hotline's operator, RAINN (the Rape, Abuse & Incest National Network).